**Q: I've validated my problem, so the MVP stage is where I stop researching and just build, right?**

Not according to Anthropic's guide "The Founder's Playbook: Building an AI-Native Startup." It observes that plenty of founders treat the MVP (minimum viable product) stage as a construction phase, but it describes the stage as still fundamentally an evidence-gathering exercise. What changes is the subject of the evidence. You are no longer studying the problem space; you are testing your solution. The specific thing to find out is whether a real, identifiable group of people considers the product valuable enough to use it, return to it, pay for it and/or tell others about it.